Blackthorn Forge MCP, the MCP server through which Claude operates Blackthorn Events in Salesforce, has a set of tools for events, sessions and tickets. These tools create and update three kinds of record: events, ticket types and sessions. They can also clone an event, which Blackthorn says happens in seconds, with a dry-run preview coming first.